**Where `2026-10-21` goes in a List RBAC Groups request**

The value `2026-10-21` appears in Anthropic's example call to `GET /v1/organizations/rbac_groups`, the Claude API endpoint with which Claude Enterprise organizations, and only those, list their RBAC Groups. It travels as a request header and is not a query parameter. That header is `anthropic-version`, typed as a string and marked optional for List RBAC Groups.

```bash
curl https://api.anthropic.com/v1/organizations/rbac_groups \
    -H 'anthropic-version: 2026-10-21' \
    -H "Authorization: Bearer $ANTHROPIC_API_KEY"
```